Reading "isn't open" on a status page, the developer of a courier firm's internal route-notes summarizer concludes that Anthropic turned the company down and starts looking for a way to resubmit.

The wording on the Enterprise Frontier Safeguards (EFS, in beta) application page in Anthropic's Verification Portal says otherwise. **Setup isn't open for this organization yet** means the company is approved, but this particular organization can't accept the terms. Her next step is to click **Contact support**.

The status she had in mind is **Not eligible yet**, which appears when Anthropic didn't approve the application or when an approval has ended. There, the action depends on what else the page says. If it states when the company can apply again, the applicant waits until then and clicks **Apply again**. If it gives no such time, the applicant clicks **Contact support**.